**Finishing a teardown when a memory store was archived by hand**

A clean exit from a Terraform teardown doesn't prove that every Claude Managed Agents memory store is gone. If a colleague archived one outside Terraform, the Anthropic Terraform provider had already stopped managing it, so `terraform destroy` left both the store and its remaining documents behind. Use the API to remove them: look up the ID by listing memory stores, then delete that store. The listing option to use for finding the archived store is `include_archived`.